**Is there a grace period after revoking a CA on an MCP tunnel?**

*I assumed that installs of our Claude Enterprise tunnel would keep working until their certificate expires or the proxy restarts. Can I revoke now and update them tomorrow?*

That assumption is wrong. Once a certificate authority (CA) is revoked on a Claude Enterprise MCP tunnel, requests fail immediately on every install that still uses it. The failures continue until one of two things happens: an Owner adds that CA to the tunnel again, or you replace the CA. Before anyone revokes a certificate during a tunnel check, the engineer lists the CA fingerprint of each install so that the Owner can see which ones are in use. Adding the CA back is never an option if its private key could be exposed.